**Q: I keep asking for the same color every time Claude draws a chart. Can I say it once and be done?**

Yes. Custom visuals, the diagrams and charts that Claude generates inline in its replies, can be personalized. Tell Claude something like "make all my visualizations pink" and Claude will remember the preference. For a change to a single visual, you can also ask in the conversation, the same way you would request a revision to text. Custom visuals are in beta and available to all Claude users on web and desktop, in both chat and Cowork; they don't render on Claude for iOS or Claude for Android.